**I'm just getting started with Claude's Memory Stores beta. Am I right that making a new store and seeing the stores I have both use the same URL?**

Yes, that's correct. In the Claude Memory Stores beta API, both operations go to `/v1/memory_stores`, and the HTTP method determines which one runs. A POST to that path is the Create a Memory Store operation, and a GET to it is List Memory Stores:

```
POST /v1/memory_stores
GET  /v1/memory_stores
```

Neither path contains a `{memory_store_id}` segment. That ID shows up only in the endpoints that act on one specific store, such as retrieving, updating, deleting or archiving it.